**An unexpected value appears in the summary block**

While debugging a procurement agent that compares supplier bids, a developer notices a value in `encrypted_content` on the block that holds the conversation summary. The replacement conversation built from that block answers once but is never saved.

The agent combines a message thread (beta `message-threads-2026-08-12`), threshold compaction (the `compact_20260112` edit, beta `compact-2026-01-12`), and task budgets (beta `task-budgets-2026-03-13`). On the Claude API, the task budgets header shouldn't be sent on a thread that uses this edit. With it, the `compaction` block might carry a value in `encrypted_content`, and the API serves a create request with such a block but doesn't store it.

The developer picks one of two setups. To stay on a thread, remove the `task-budgets-2026-03-13` header. To keep task budgets, send the conversation without `thread`.